Code execution in the Claude API is an option that Claude may take, not an instruction it must follow. After the code execution tool is added to a request for a supported model such as `claude-opus-5-6`, Claude first evaluates whether running code would help answer the question. It skips the sandbox and replies directly for simple arithmetic, well-known math facts, simple unit conversions and translations. The same goes for factual, conversational and creative requests.